A 20-30% improvement in developer velocity, and faster feature development across the platform, is what Anthropic's customer case study reports for the engineers at the legal technology company Wordsmith. The gain followed a change in tooling, in which the engineering team gave up many of its licenses and moved to Claude's development environment. That tool, which Wordsmith's engineers took up extensively, is Claude Code.